Cramped spacing on one tab, a missing chart or metrics that need explanation are the sort of things a user notices after opening a generated workbook or deck. Each becomes a precise instruction to Claude: "Include margin notes explaining what each metric means," or "Add a chart showing donor acquisition cost over time," or "Tighten the spacing on the trend analysis tab." Working this way, through repeated rounds of specific feedback on Claude's first draft, is iterative refinement.